The Clinical Trial Protocol skill in anthropics/healthcare is built on what its README calls a modular, waypoint-based architecture. The protocol is developed in modules so that the work stays within output token limits, a feature listed as "Token-Efficient". A second feature, "Resume from Any Step", means that an interrupted workflow can continue from any step of the process.